Reviewing an old Python service for a bike-share help line, a new hire finds log rows full of one-word fragments. A startup routine asks Claude for the shortest possible reply, discards it, and exists only to get the long instructions loaded ahead of callers.

That routine is the `max_tokens: 1` workaround for warming the Claude API prompt cache, which stores a prompt prefix for reuse. Where the request allows it, `max_tokens: 0` is preferred. No output is produced, so nothing needs discarding, no output tokens are billed, and the intent is unambiguous. A cache write is still charged if the prefix is not already cached.

```python
import anthropic

client = anthropic.Anthropic()

client.messages.create(
    model="claude-opus-5-6",
    max_tokens=0,  # was 1
    system=[{
        "type": "text",
        "text": "...long help-line instructions",
        "cache_control": {"type": "ephemeral"},
    }],
    messages=[{"role": "user", "content": "warmup"}],
)
```

Zero is rejected with `stream: true`, `thinking.type: "enabled"`, `output_config.format`, a `tool_choice` of type `tool` or `any`, and inside Message Batches.